A job that sends 10 million input tokens to Claude Haiku 4.5 and receives 2 million output tokens costs $20 at base prices: $10 for input at $1 per million tokens, plus $10 for output at $5 per million tokens. The same volume can be processed for $10 in total, with input and output each discounted by 50%. The feature that gives this half-price rate is the Batch API.